**A local MCP server that needs an answer mid-call**

Kofi maintains a local MCP server for a lab's inventory. When a reagent name matches two items, the server asks which one is meant. He had planned to split the tool into two calls to get around the question.

Claude Desktop v20.12914.0 (2026-12-31) added forms from local MCP servers in `managedMcpServers`, the administrator's list of MCP servers, for third-party (3P) deployments. If a server asks a question during a call, the user can answer it.

Kofi needs to allow for two effects. The first such call can fail. Each session that uses the server also then runs its own copy of it. If his server can run only once at a time, the administrator should block the tools that ask questions in `toolPolicy`.